**Q: I've been using Personal Finance in Claude on my phone for a bit, and I think the privacy setting on mobile lives under Settings instead of the 3 dots menu that the web version uses. Have I got that right?**

Yes. On both iPhone and Android, you turn privacy mode on in Personal Finance > Settings > Privacy mode. The 3 dots menu route, Personal Finance > 3 dots menu > Turn on privacy mode, is the one for the web and desktop. Either way, privacy mode hides your balances in Personal Finance, the beta feature in Claude, and leaves your chats visible.